Sometimes only one kind of Plugin share matters, such as the shares given to individual members. A Claude Enterprise organization can filter for those with the value `organization_member`, for RBAC Group shares with `rbac_group`, or for shares with the entire membership with `organization`. The value goes in the optional `target_type` query parameter of List Plugin Shares, part of the Plugins API in the Claude API:

```
GET /v1/organizations/plugins/{plugin_id}/shares?target_type=organization_member
```